masnet-licitaciones is the skill of the Masnet plugin for Claude that searches, reviews and evaluates Mercado Público tenders (licitaciones) in Masnet. It is meant for moments when a person asks about tenders or opportunities, for example the ones closing soon or the ones kept in a folder or under a tag. Masnet is a plugin for Chile's public procurement.